Before changing an agent's tool list, a greenhouse-automation dashboard runs one check: is the conversation quiet? The check passes, the change is sent, and now and then a 400 error comes back anyway. In each failing case the agent had a multi-step irrigation job on hold.

The dashboard is testing half of the rule. In Claude Managed Agents (beta), a session accepts an update to its agent configuration only when two things are true together: its status is `idle`, and it has no open workflow run. A run counts as open whether it is running or paused, and either kind makes the update return 400 on a session that reads `idle`. The held job is a paused run. The dashboard needs to confirm that every run has ended, or have a `user.message` ask the agent to stop its runs, before sending the update.